A countdown widget on an online university's review dashboard resets whenever Anthropic sends a follow-up message that carries a date. The developer treats the newest date as the new deadline for the investigation.

That logic is wrong for Enterprise Frontier Safeguards (beta). The follow-up is a Safety Notice, and its `respond_by` field says when Anthropic asks for an answer, or is `null`. It doesn't extend the 7 calendar days that a team has to respond to a Safety Case, Anthropic's request to investigate a set of messages.

The widget should compute the deadline from `created_at` in the Safety Case file, because the 7 days count from that time. A Safety Case with `created_at` of `2026-11-23T18:42:07Z` is due by `2026-11-30T18:42:07Z`, whatever a later notice says. Show `respond_by` separately, and handle `null`.